**What do the rate limits on Claude's Message Batches API count? Only my API calls?**

They count two separate things. The first is the HTTP requests you make to the Batches API. The second is the number of requests within a batch that are waiting to be processed. Making few HTTP calls therefore doesn't exempt you, because the requests queued inside a batch are limited too.

Separately from these rate limits, processing might be slowed based on current demand and your request volume. In that case, more requests might expire when the 24-hour processing window ends.